# Shared steps and model-specific steps in a Claude Opus 5.6 migration

Moving Messages API code to Claude Opus 5.6 (`claude-opus-5-6`) is not one fixed procedure. Ten starting models are covered: seven Opus models (Claude Opus 5.5, 5, 4.8, 4.7, 4.6, 4.5, and 4.1) and three Sonnet models (Claude Sonnet 5.6, 5.5, and 5). Each has its own list, built from steps that everyone performs and steps tied to particular models. Claude Managed Agents follow a separate procedure. The steps described here belong to the shared group, so they hold for all ten models.

## Reaching the model

Availability comes first: confirm that your platform offers Claude Opus 5.6. After that, change the model ID and update every SDK, framework, or gateway that has to recognize it. Two platforms add work. On Amazon Bedrock, check the endpoint and the regional prefix. On Microsoft Foundry, create a deployment hosted on Anthropic.

## Data retention

Claude Opus 5.6 carries a data retention requirement. You must meet it if you have zero data retention (ZDR) or use a cloud platform, and the model you are leaving makes no difference.

## Conversations that outlast the switch

Some conversations begin on the old model and continue on Claude Opus 5.6. Keep sending the full history when a conversation changes models. Applications that use compaction, which summarizes a conversation, also need to leave room for long summaries.

## Why the shared steps are not enough

A request in which only the model ID changed can return a 400 error on Claude Opus 5.6 even though it works on the current model. A team coming from Claude Opus 4.5, for example, also has thinking budgets, sampling parameters, and prefill to remove, because Claude Opus 5.6 rejects all three.